`--channels` is a Claude Code flag that was added in version 2.1.80 as a research preview. It allows MCP servers to push messages into a Claude Code session. Two later releases changed it: 2.1.81 added a permission relay, through which channel servers that declare the permission capability can forward tool approval prompts to the user's phone, and 2.1.83 disabled `AskUserQuestion` and plan-mode tools when `--channels` is active.